After tweaking a script, a quantitative developer opens the Word output and finds the revenue table's backgrounds have turned black.

The tear-sheet skill in the S&P Global plugin, in Anthropic's anthropics/financial-services GitHub repository, warns about this: in docx-js, the library that builds the document, the `SOLID` shading type causes black backgrounds. The skill requires `ShadingType.CLEAR` always and `SOLID` never. Its header banner shows the pattern:

```javascript
shading: { type: ShadingType.CLEAR, color: "auto", fill: COLORS.PRIMARY },
```

The rest of its specification for financial tables is a #D6E4F0 header row with bold dark text, body rows alternating white and #F2F2F2, and thin #CCCCCC borders (`BorderStyle.SINGLE`, size 1). Cell padding, in the layout unit DXA, is 40 at top and bottom and 80 at left and right. All numeric columns are right-aligned.